The reranking example in the Claude Cookbook guide "Enhancing RAG with contextual retrieval" (September 13, 2024) draws its candidates from contextual embeddings alone, meaning chunks that had relevant context added before they were embedded. It does not sit on top of the guide's full contextual BM25 hybrid search, which merges semantic and Elasticsearch BM25 results. The guide presents this choice as a simpler reranking pipeline.